`slack_channel` is one of the six settings levels nested under `sources.guest_policy` and `sources.instructions` in the `anthropic_beta_claude_tag_slack_workspace` data source of the Anthropic Terraform provider. The `sources` block reports which settings level a workspace setting comes from. The `slack_channel` level holds a single read-only string, `slack_channel_id`, which is the channel's identifier and starts with `slch_`.

```
sources.guest_policy.slack_channel.slack_channel_id   (String)
sources.instructions.slack_channel.slack_channel_id   (String)
```